For months, Aiko has kept a spreadsheet of well-known MCP (Model Context Protocol) servers for the coding bootcamp she teaches, copying links from blog posts and chat threads. She would like one public place where most of them can be found.

The official MCP Registry is meant to be that place: an open catalog and API for publicly available MCP servers, hosted at `registry.modelcontextprotocol.io`. Among the success criteria in the MCP Registry Working Group's charter is that a majority of popular, publicly available MCP servers be published to it. That is a target rather than a report of current coverage, and outreach to maintainers of popular servers is listed as Ideating with a Q3 2026 target. Aiko should also know that the registry holds metadata only. It does not host server code, and it does not rank servers for users.